**Q: `--control-fd` in srt: which fd numbers are valid, and what if the channel dies?**

The Anthropic Sandbox Runtime's `--control-fd` option, which reads config updates while a command runs, needs a readable descriptor given as an integer of 3 or above. Numbers `0` to `2` are the standard streams. If srt cannot read the descriptor it was given, it exits with an error instead of running the command, so a dead channel never passes for a live one.

What happens when the channel dies later depends on timing. If it dies before delivering a single update, it takes the command down with it. If it dies after delivering one, srt says so and the command keeps running under the config last applied.